**Q: If an engineer writes up a math algorithm in pseudocode, that makes it technical enough to get past the eligibility check in `/ip-legal:invention-intake`, right?**

No. The invention-intake skill in Anthropic's claude-for-legal ip-legal plugin lists a mathematical algorithm on its own as a § 101 red flag (🔴) "even as dressed up in pseudocode." Section 101 is the US subject-matter eligibility test. The skill's other red flags here include a pure business method without technical implementation, such as "a method of pricing widgets more efficiently"; organizing human activity (scheduling, pairing, matching, reviewing) without a technical improvement; and a claim that reads as "do [known thing] on a computer" with no improvement to the computer itself. A red flag is a screening verdict, not a legal conclusion.